To try a demo that was shown at a model launch, a reader needs its exact prompt and setup, and Anthropic's DevRel team publishes both in a directory called `launch-demos/`. A different purpose, showing what is possible by presenting a result and how it was built, is served by `demos/`, whose entries are not meant as templates to fork. Both directories are in the GitHub repository anthropics/claude-code-playground.